**Q: Am I right that in Canopy you plan a sprint from the backlog page just by dragging issues into it?**

Yes, that is one way the Canopy build plan specifies it. The plan, `prompts/canopy/BUILD_PLAN.md` in Anthropic's archived repository anthropics/riv2025-long-horizon-coding-agent-demo, puts active and future sprints at the top of the backlog view as collapsible sections. Each shows a name you can edit inline, a start-to-end date range, story points as "X of Y" completed, an issue count, and "Start Sprint" / "Complete Sprint" actions. All unscheduled issues sit in a section headed "Backlog". Dragging one up or down there changes its priority order, and dragging it into a sprint section plans it for that sprint.